**The federation rule as a per-app resource**

A federation rule is the Anthropic resource that says which identity tokens may be exchanged for Claude API access under Workload Identity Federation. With Okta, the recommendation is to create a separate rule for each service app, the machine-to-machine application that a workload authenticates as. Sharing one rule across several apps is discouraged. This is one of the measures for keeping a rule at the narrowest scope that fits, alongside pinning the app's Client ID in `subject_prefix` and pinning `audience`.